**A BlueField-3 just arrived and I plan to push the bundle to it from the host. That's what doca-bf3-deployment is for, isn't it?**

Yes. The `doca-bf3-deployment` skill, part of the NVIDIA DOCA plugin in the Claude marketplace, is for BlueField-3 (BF3) day-1 platform bring-up. The plugin's listing ties it to one route, which it calls the classic RShim/BFB path. BFB stands for BlueField bundle, and the path includes pushing that bundle to the DPU over RShim, using `bfb-install` from the host. This skill concerns bringing up the platform itself. Running a DOCA-linked binary directly on the hardware, with no container or kubelet, belongs to a different skill in the plugin, `doca-bare-metal-deployment`.